A rollout team deploying Claude as part of a Claude Cowork rollout picks its Help Center reading by platform, because Mac and Windows each have their own article. An organization with Mac computers looks for "Deploy Claude for Mac," one with Windows computers looks for "Deploy Claude for Windows," and one with both kinds has a use for both articles.